In the Claude Console, the **Request tier increase** button sends a request for more Claude API capacity. It appears on the Rate limits page at platform.claude.com/spending/rate-limits and covers both higher rate limits and a higher monthly spend cap, which is the most an organization can spend on the API in a calendar month. Anthropic support is also able to raise limits, and urgent needs should go there, at support.claude.com. Organizations on Claude Platform on AWS use a button with a different name on that page, **Request higher limits**.